**Q: I was going to set networking to `unrestricted` on all my Claude managed agent environments so nothing breaks. Isn't `limited` only about the sandbox anyway, with the web tools unaffected?**

`limited` covers both. In a managed agent environment on Claude Platform (the definition of the sandbox where the agent runs), `limited` networking means that the sandbox and the web tools reach only the hosts you list in `allowed_hosts`.

Rather than defaulting to `unrestricted`, decide by task. If the task needs no network, such as creating a file and counting its lines, use `"networking": {"type": "limited"}` and list no hosts. If you know which hosts the agent needs, list them in `allowed_hosts`. Use `unrestricted` only when the agent must reach sites that you can't list in advance.